An engineer at a parcel-locker company searches the monorepo for `prefix_mismatch_behavior` and finds nothing, although services in four languages supposedly control how Claude Fable 5.1 treats thinking that no longer matches the conversation.

The search misses because the Claude SDKs spell these beta fields differently:

| API name | Java, PHP | C#, Go |
| --- | --- | --- |
| `block_binding` | `blockBinding` | `BlockBinding` |
| `prefix_mismatch_behavior` | `prefixMismatchBehavior` | `PrefixMismatchBehavior` |
| `input_transformations` | `inputTransformations` | `InputTransformations` |

The first two belong to the request's `thinking` settings, where the behavior is `"error"` for a 400 or `"drop_block"` to let the request succeed. The third is the response array that lists dropped blocks. In all four languages, the behavior setting needs the `thinking-binding-controls-2026-08-01` beta header, plus `compact-2026-09-04` when the request uses compaction. Claude Sonnet 5.5 and Claude Haiku 5.5 support the binding only with adaptive thinking.